The Frontier Deployed Engineer Residency, the first program of Anthropic's Claude Frontier Academy, follows the medical model for building expertise. Doctors learn from practicing physicians, train on real cases, and are assessed before they practice alone. In the same way, engineers in the Residency learn from practitioners, practice on realistic cases, and are assessed on their work before they earn the credential.